Cost Basis Stack, listed as Cost Basis Stack Per Wallet (`COST_BASIS_STACK_PER_ACCOUNT`), is a TRES Finance report that shows lot-level inventory, meaning the individual tax lots. It does not show the current wallet balance. According to the tres-report-advisor skill in the TRES Finance plugin for Claude Code, a quantity in this report that differs from the Assets UI is expected, and the source of truth for current balance is the Asset Balances report.